**Q: I deployed Claude for PowerPoint with the manifest file yesterday afternoon, and people are already messaging that they can't find it. Did I mess up the upload?**

Not necessarily, since a day is still inside the normal window. After a custom manifest deployment (the XML upload used when the Office Store is disabled), Claude for PowerPoint can take up to 72 hours to appear for the users you assigned. Those users may also have to restart PowerPoint before it shows. Tell them to look for Claude in PowerPoint's Home ribbon. The first time they use it, they sign in with their Claude credentials.